**A "clear history" button that only clears the screen**

A Spanish practice app runs lessons on Claude Managed Agents, with the tutor chatting while slow exercise generation happens in the background. Its "clear history" button wipes the app's own display, and the developer assumed that old lessons also vanish on the platform side.

They remain. The lessons use async tools (beta, select models), and sessions are stateful resources whose transcripts persist until you delete them. For the button to remove a transcript, the app has to carry out that deletion.

Two data handling statuses apply to async tools in Claude Managed Agents. The feature is not eligible for zero data retention (ZDR), with one exception for self-hosted Managed Agents under Legacy ZDR. It is also not eligible for HIPAA, a status that applies to all Managed Agents sub-features.